**The Wealth.com Plugin for Claude: An Overview**

Wealth.com appears among the plugins in the Claude marketplace on claude.com. Its listing describes it as a way to bring estate-planning intelligence into Claude, and it names its audience as financial advisors and their teams. The material it makes available to Claude consists of clients' estate plans, tax returns and documents.

The starting point is the advisor's book, meaning the set of clients the advisor serves. According to the listing, an advisor can look up any client in that book and pull a complete picture of the client's estate in seconds. The listing presents this as a replacement for two manual chores: switching between tabs and digging through PDFs.

Six key capabilities are named for the plugin:

1. Client lookup
2. Estate snapshots
3. Risk analysis
4. Executive summaries
5. Annual Tax Lookback reports
6. Document intelligence, covering wills, trusts, tax returns and statements

The first two capabilities correspond to the lookup described above, in which an advisor finds a client and then retrieves a view of that client's estate. The listing's headline sums up the offering as "instant snapshots, risk analysis, and advisor-ready summaries," three phrases that line up with the second, third and fourth items. The last two items concern tax reporting and the client documents themselves. The marketplace page carries an "Add to Claude" link.